A bioinformatician likes to save disk space by linking to files in a shared library. He plans to link his papers into a directory called "Trial odds 2" and to reuse last week's directory for a second study.

Each of those habits conflicts with how the Clinical Trial Forecast skill, from Anthropic's anthropics/life-sciences repository, treats its run folder, the directory holding a run's uploads and outputs.

Files must be copied in, because the run ignores symbolic links and hidden files. The folder's full path may hold only letters, digits and `. _ - /`, so a name with spaces is out, while `/home/you/trial-forecast` fits. Each trial needs a new run folder, because a run resumes from whatever it finds in `outputs/`. Reusing last week's folder would have the second run resume from the first trial's outputs.